The Google Workspace integration, which connects Claude to Gmail, Calendar and Google Docs, was in beta as of April 15, 2025 and available to all paid users in profile settings. Anthropic attached one condition for organizations. On the Team and Enterprise plans, admins had to enable Google Workspace access domain-wide before individual users could connect their accounts.